Claude Enterprise per-seat activation credits, announced by Anthropic on June 2, 2026, came with an expiry date. The $1,000 in usage credits given to each eligible new Claude Code or Claude Cowork user on a usage-based Claude Enterprise plan was set to expire 90 days after it was issued. Once a user's credits were used up, usage was billed as normal.